Developers who want to look up data in the database behind a Ruby on Rails app, without writing to it, have a plugin for that job in the Claude marketplace. It targets apps running Rails 8.2+ and sends its read-only queries through the `rails query` command. Lewis Buckley made the plugin, which is listed under the name Rails Query.